**To attach a workspace to a telemetry destination in Anthropic's Go SDK, I pass the destination ID as the string argument, same as when listing its workspaces, correct?**

No, that string is the workspace ID. In anthropic-sdk-go, `client.Organization.TelemetryDestinations.Workspaces.List` takes the destination ID positionally, but `Add` and `Remove` take the workspace ID there. Both call /v1/organizations/telemetry_destinations/{destination_id}/workspaces/{workspace_id}, with `Add` using POST and `Remove` using DELETE.

```go
// addBody is an anthropic.OrganizationTelemetryDestinationWorkspaceAddParams
added, err := client.Organization.TelemetryDestinations.Workspaces.Add(ctx, workspaceID, addBody)

// removeBody is an anthropic.OrganizationTelemetryDestinationWorkspaceRemoveParams
removed, err := client.Organization.TelemetryDestinations.Workspaces.Remove(ctx, workspaceID, removeBody)
```

`Add` returns `*anthropic.TelemetryDestinationWorkspace`, and `Remove` returns `*anthropic.DeletedTelemetryDestinationWorkspace`. Both kinds of ID are plain strings, so the Go compiler will not flag it if you swap them.